A developer maintaining a recipe-translation service has only a few jobs in a test setup and wants to exercise the paging code for one agent's history.

With Claude Managed Agents (beta) and the Python SDK, `client.beta.sessions.list` returns a page of sessions. Setting `limit=1` makes even a few results span several pages, and `agent_id` narrows them to one agent:

```python
first_page = client.beta.sessions.list(limit=1, agent_id=agent.id)

second_page = client.beta.sessions.list(
    limit=1, agent_id=agent.id, page=first_page.next_page
)
for listed_session in second_page.data:
    print(f"{listed_session.id}: {listed_session.status}")
```

Each page holds its sessions in `.data`. The `next_page` cursor marks the following page and goes back in as `page`; it is `None` on the last page. Passing `page=second_page.prev_page` returns to the previous page. When the code only moves forward, as in a nightly report, the page object is also directly iterable.